One call in the US and the next routed globally: the legacy Claude Platform opt-out could not do that, since it was a single organization-level switch that held every request on US-based infrastructure. Request-level flexibility now comes from a value sent with each `POST /v1/messages` call, either `"us"` for US-only inference or `"global"` for any available geography. The value has to be among the geos that the workspace allows, or the API returns a 400 error. This per-request control is `inference_geo`, available on Claude 4.6 and later models.